**Does keyword-clustering just group phrases that share words?**

No. In Automations.app's Keyword Research Skills plugin for Claude, the keyword-clustering skill groups keyword variants on two bases, according to the marketplace listing: overlapping organic URLs and user intent. Overlapping organic URLs means the same pages appear in the unpaid search results for different queries. User intent is what the searcher is trying to do. The skill is used for a practical page-planning decision, which is working out which queries belong together on one page and which ones need distinct pages of their own.